**Q: What comes back after I create an organization invite with the Claude API? I need to know which fields I can store.**

`POST /v1/organizations/invites` returns an `OrganizationInvite` object with these fields:

- `type` is always `"invite"`.
- `id` is the ID of the invite.
- `email` is the address of the user being invited.
- `role` is the user's organization role.
- `status` is `accepted`, `deleted`, `expired` or `pending`.
- `created_by` identifies who sent the invite, or is null if the sender isn't recorded.
- `rbac_group_ids` lists the RBAC group IDs (Claude Enterprise organizations) to assign on acceptance, and is `[]` when there are none.
- `invited_at` and `expires_at` are RFC 3339 datetime strings for creation and expiry.
- `accepted_at` is an RFC 3339 datetime string for acceptance, and it can be null.